**Lab: renew a hand-made tunnel certificate and confirm the route**

This exercise assumes a local development copy of the Docker Compose stack for MCP tunnels on Claude Platform (research preview), installed without programmatic access. During install you generated a CA (`data/ca.crt`, `data/ca.key`), registered it in the Claude Console, and signed a server certificate with it. The `echo` route in the proxy configuration points at the sample MCP server.

**Step 1: prepare the shell.** Move into `mcp-tunnel/`. If the shell is new, set the tunnel domain first, because the certificate request uses it as the common name.

```bash
export TUNNEL_DOMAIN=YOUR_TUNNEL_DOMAIN_HERE
```

**Step 2: build a certificate signing request (CSR) from the existing key.**

```bash
openssl req -new -key data/tls.key -out /tmp/server.csr \
  -subj "/CN=${TUNNEL_DOMAIN}"
```

**Step 3: sign it for 90 days.** The extension file `data/tls.ext` is the one written at install.

```bash
openssl x509 -req -in /tmp/server.csr \
  -CA data/ca.crt -CAkey data/ca.key -CAcreateserial \
  -out data/tls.crt -days 90 \
  -extfile data/tls.ext
```

The result overwrites `data/tls.crt`. The signer is the CA you already had, so the CA registered in the Console does not change.

**Step 4: verify end to end.** Have Anthropic's side call an upstream MCP server through the tunnel. For the sample server, the address is `https://echo.<your-tunnel-domain>/mcp`. Upstream servers exposed this way can be attached either to the Messages API or to a Managed Agent.